**Q: I'm new to this. My Google credentials are ready, but where do I actually tell Claude Code to use Claude Models on Google Cloud (Anthropic managed)?**

Put three variables in the `env` block of your user settings file, `~/.claude/settings.json`. If you don't have that file yet, create it with this content:

```json
{
  "env": {
    "CLAUDE_CODE_USE_ANTHROPIC_GOOGLE_CLOUD": "1",
    "ANTHROPIC_GOOGLE_CLOUD_PROJECT": "my-project-id",
    "ANTHROPIC_GOOGLE_CLOUD_WORKSPACE_ID": "wrkspc_01ABCDEFGHIJKLMN"
  }
}
```

Replace `my-project-id` with your Google Cloud project ID, and replace the `wrkspc_` value with your own workspace ID. If you want the configuration to apply to just one shell or one CI job, skip the settings file and set those three variables in that environment. This setup needs Claude Code v2.1.307 or later.